Uploading, combining, reading, searching, refreshing access and deleting all appear in the tool names of one lease connector for Claude. Two names mention upload (`lease_prepare_upload` and `lease_open_upload`), two mention reading (`lease_read_pdf` and `lease_read_pages`), and the others in this group are `lease_combine_pdfs`, `lease_search_text`, `lease_refresh_pdf_access` and `lease_delete`. These tools belong to CREparser Lease Abstraction, listed in the Claude marketplace.